A retail company's employees get their Claude accounts automatically from the corporate login system. A developer building a store-manager portal wants an "add a colleague" button that emails a join link, and is about to write the API call behind it.

That design will not work for this company. In Claude Enterprise (claude.ai), the Admin API normally sends invitations through `POST /v1/organizations/invites`. Organizations whose identity provider, the system that manages company logins, provisions users automatically cannot create invites through the API. The restriction covers both kinds of automatic provisioning: JIT and SCIM. Before building any invitation flow on the Admin API, the developer should find out whether the organization's identity provider provisions users in either way. If it does, the portal's button cannot rely on the invite-creation endpoint.